# Worked example: starting the files for `acme-msa-2026`

The matter-workspace skill in Anthropic's claude-for-legal product-legal plugin writes a `matter.md` and a `history.md` for each matter, meaning each client engagement. Suppose a practitioner opens one with the slug `acme-msa-2026`.

At the very top of `matter.md` goes the work-product header, which follows the plugin config's `## Outputs` section and varies by role (see `## Who's using this` in the practice-level CLAUDE.md). Beneath it are the title "Matter: [Client] — [short description]" and the fields Slug, Opened (in YYYY-MM-DD form), Status (active) and Confidentiality, which is standard, heightened or clean-team.

Under Matter type, the template offers vendor MSA, customer agreement, NDA, SaaS subscription, amendment, renewal, or other. The practitioner in this example picks vendor MSA and adds a one-line rationale.

Matter-specific overrides come later in the file. They capture any deviation from the practice-level playbook that applies to this matter and only this matter. The template illustrates them with three sample lines, where LoL stands for limitation of liability:

```markdown
- [e.g., "LoL cap: client requires 24 months, not house standard 12."]
- [e.g., "Tone: relationship-preserving — counterparty is a strategic partner."]
- [e.g., "Governing law: must be English law, not Delaware."]
```

The second file, `history.md`, begins with a dated "Matter opened" entry stating that intake is completed, giving the slug and noting active status. Initial context worth preserving beyond matter.md also belongs there; the template's sample reads "Opened in response to inbound MSA draft from [counterparty]." The log is append-only, and its most recent entry sits at the top.